Before approving any outside guidance, a build engineer at a small game studio asks one question: what exactly was it checked against? Priya has been handed advice on putting Zoom calls inside an Unreal Engine project and wants version numbers.

The Meeting SDK Unreal Guide, part of the partner-built Zoom plugin in Anthropic's knowledge-work-plugins repository, gives them in its validation snapshot. The local package checked was:

```
zoom-meeting-sdk-unreal-engine-6.1.5-full
```

The guide lists that package with `UE v5.4.3`, where UE stands for Unreal Engine, and notes that it came with a sample project.

Priya can write both identifiers next to her studio's own Zoom Meeting SDK package name and engine version and compare them. The comparison fits the guide's first piece of practical guidance, which is to validate wrapper version alignment before coding.